The pricing-promotions skill of the merchant agent in Anthropic's anthropics/commerce-agents repository describes how to treat a slow mover, an item selling slowly, that is handed over from inventory-operations. The item arrives with its units, age and pace. Claude is told to add the margin room from pricing context (returned by `get_pricing_context`), say which way the numbers point, and stage the markdown only if the operator picks it.